Taking the blocked material out of what the app will send, along with any file Claude would reread, is how a user gets a stuck conversation going. Adding new messages doesn't help when the Claude Enterprise organization's AI security server judges the full transcript: each request carries the complete conversation, the rejected message is still in it, and the server denies again. This repeated blocking follows from how Inference hooks deliver transcripts.